Under the ad-manager skill in Anthropic's Small Business plugin, Claude is to write ad copy containing only what the business owner actually offers. The skill describes ad copy as a public promise the owner is legally responsible for, so an invented guarantee or price is "a liability, not a creative flourish." Where a stronger claim would help, the instruction is to ask the owner whether it is true rather than writing it and hoping.